**How big is a DSMB in Anthropic's clinical-trial-protocol skill, and what does it actually do when it meets?**

The skill's Section 10.6 guidance describes the data and safety monitoring board (DSMB) as 3-7 independent experts, drawn from clinical, biostatistician and ethicist roles, operating under a formal charter. Meeting frequency is a choice among quarterly, semi-annually or annually. Closed sessions deal with unblinded data, while open sessions use blinded data. The board reviews unblinded safety and efficacy data, assesses benefit-risk and evaluates the stopping rules. It then recommends whether to continue, modify or terminate the study.